A graduate student named Hye-jin is working through survey results with Claude Code on her Linux laptop. She has heard that the tool can now turn numbers into a picture right in the terminal, and she is trying to find out how to make one appear.

The way to start is to ask Claude Code for a chart. Hye-jin types a prompt requesting one, and the chart is drawn in the terminal by easel, a mod built into Claude Code. Anthropic announced this in its changelog on November 20, 2026, illustrating it with a prompt that asks for a chart and blue bars that rank five regions. Her laptop's operating system qualifies, since the charts are available on macOS and Linux. She also needs Claude Code 2.1.330 and a Pro, Max, or eligible Team or Enterprise plan.